**Questions from former users of the Claude Science desktop app**

*Where did the app go?*
The standalone Claude Science desktop app has closed. Claude Science moved into Claude, where you turn it on. To add the work you did in the app, go to claude.ai/move-claude-science.

*How do I see the code that Claude ran?*
After Claude has run code with Claude Science, look for the book icon, **Notebook**, at the top of the chat. It shows the code step by step, along with the results and figures.

*Can I change a step and rerun it there?*
No. The Notebook view allows neither editing nor running code. You can download it as a Jupyter notebook.

*I use the new version of projects (beta). Where is the notebook?*
Open the thread's menu and select **Claude Science** (or **More**), then **Notebook**. The same menu has **Review**, for having Claude check its work.

*Can I explore my own structure and alignment files?*
Yes, on a computer. Attach a protein structure, molecule, sequence alignment, genome track, or notebook, then select it in the chat to open an interactive viewer. The file opens as plain text in HIPAA organizations and in some Enterprise organizations, among them those with the Compliance API turned on. Team and Enterprise plans need **Artifacts** on for interactive viewers.

*Can Claude build something clickable from my results?*
Ask for an interactive page. It can contain viewers for results such as tables, molecules, or protein structures. One sample request is "Make a page that shows this structure and lets me click each binding site."